**A page can change between approval and execution**

A browser call that was approved can end up running against a page that has since changed. Claude's browser SDK toolset, in beta for Python and TypeScript, performs no second check of the page before executing the call. When deciding what your `confirm` callable approves or refuses, account for this gap: the basis for an approval is the last state report, not the page at the moment the call runs.